Stress tests in Claude 3D Builds estimate whether a part might bend or break under a load. One is added by asking in the chat. The tests check one part at a time and don't account for joints, tipping, or sudden impacts. They may also not fully account for a print's infill, meaning how solid the inside of the print is. A design that passes can still fail, so a qualified person should review anything that could hurt someone if it fails. 3D Builds is in beta on Pro, Max, and Ultra plans.